**I'm writing a Go service that watches Managed Agents events. Is listening for `session.error` enough to catch every workload authorization grant failure?**

No, because that event covers failures while the session is connecting to the MCP server. If Anthropic can't get a valid token for the `wag` credential during a tool call, or the server rejects the token at that point, the session emits an `agent.mcp_tool_result` event with `is_error` set.

In the Go SDK the field is `IsError`, and C# uses the same name. Java and PHP call it `isError`. Inspect that field on tool result events in addition to handling `session.error`. Workload authorization grants, which let an agent call a server under its own identity, are in beta in Claude Managed Agents.